A legal operations manager supports both a general counsel and an executive assistant who is not a lawyer. She asks which parts of a minutes package get a marking at the top, and whether both colleagues will see the same wording.

The board-minutes skill in Anthropic's corporate-legal plugin treats three things as work product: the drafting notes, the placeholder flags and the review checklist. It tells Claude to prepend the work-product header to them. The header text comes from the `## Outputs` section of `~/.claude/plugins/config/claude-for-legal/corporate-legal/CLAUDE.md`, and it differs by user role, which is set under `## Who's using this`. The skill marks the spot like this:

```
[WORK-PRODUCT HEADER — per plugin config ## Outputs — differs by role; see `## Who's using this`]
```

The minutes as circulated get no such header, because the skill treats them as a corporate record that is not privileged.